**I want friendlier wording in the PR text the Sentry autofix host writes. Can I add a sentence like "this resolves the crash"?**

No. Text the host server writes into a pull request uses the verbs fix, close and resolve exactly once, in this line:

```
Fixes <SHORT-ID>.
```

The short ID is the Sentry issue identifier, such as `SHOP-1A`, and the line must end with a period. Sentry's reference span runs through plain words and newlines until it reaches punctuation, which is the reason the quickstart's `CLAUDE.md` gives for the rule. `hasClosingReference` in `src/github.ts` mirrors both Sentry's parser (`src/sentry/utils/groupreference.py` in getsentry/sentry) and GitHub's keyword rule.